**Filling in a feature table for Claude Platform. What goes in the data handling columns for fast mode, and do they cover agents too?**

Fast mode, the premium-priced option for higher output speed, gets these entries:

| Item | Value |
| --- | --- |
| HIPAA | Eligible |
| Zero data retention (ZDR) | Eligible, with restrictions that apply to Covered Models |
| Applicable endpoint | `/v1/messages` with `speed: "fast"` |

Keep the Covered Models qualification attached to the ZDR row, since that status is not unconditional. On your second question, exactly one endpoint is named as applicable for this data handling: the Messages API endpoint with `speed` set to `"fast"`. Managed Agents supports fast mode on some Opus models, but no Managed Agents endpoint is listed for these statuses, so don't extend the rows to agents on this basis.